**Does folder layout or file naming matter in an Agent Skill? I'm on Windows, and my files are called things like `doc2.md`.**

It matters, because Claude moves through a Skill's directory like a filesystem. Three habits help:

- **Paths:** Write forward slashes, as in `reference/guide.md`, even on Windows. Avoid backslashes.
- **Names:** Choose a name that signals the content, such as `form_validation_rules.md` in place of `doc2.md`.
- **Directories:** Group by domain or feature. `reference/finance.md` and `reference/sales.md` are good, while `docs/file1.md` and `docs/file2.md` are bad.

After reorganizing, test the Skill with real requests to verify that Claude can navigate the structure and reach the files it needs.